**`read_page` parameters? Anything required?**

Nothing is required. The `read_page` tool in the browser toolset of the Claude Messages API returns a page's accessibility tree and has four inputs, all optional and all allowed to be null:

- `depth` sets the maximum tree depth.
- `filter` chooses which elements to include.
- `ref` is the element reference to read a subtree from. Omit it and the read starts at the page root.
- `tab_id` is the tab to act on. Omit it and the active tab is used.

These make up the `BrowserReadPageInput` type. With an empty input, the tool reads the active tab from the page root.